**Government Entities (Red Team Access)**

The Government Entities provision of Red Team Access in Anthropic's Cyber Verification Program lets an existing authorization stand in for three requirements. A FISMA Authority to Operate with an annual independent Inspector General assessment against NIST SP 800-53, or an equivalent national scheme, satisfies the Managed Devices, Background Checks, and Incident Procedure requirements. All other Red Team Access requirements continue to apply to the government customer.